# The mouse in Claude Code's fullscreen rendering

Fullscreen rendering is a Claude Code display mode in which the program scrolls the conversation itself. Scrolling and text selection both behave in ways that the terminal alone doesn't decide.

## Scrolling

A wheel notch may move fewer lines than you like. The `/scroll-speed` command raises the lines per notch and saves the choice, and the `CLAUDE_CODE_SCROLL_SPEED` environment variable is an alternative. Neither applies in the JetBrains IDE terminal, where Claude Code uses its own scroll handling. `PgUp` and `PgDn` jump half a screen at a time and leave the speed as it is. To return to the terminal's native scrollback, switch to the classic renderer with `/tui default`.

## Selecting over SSH

On a remote machine reached by SSH, Claude Code has no way to run a clipboard tool on your local computer. Outside tmux, text that you select in fullscreen rendering, or copy with `/copy`, travels to your terminal as an OSC 52 escape sequence. Whether it lands on the clipboard is up to the terminal. The notice `sent N chars via OSC 52` isn't proof of arrival, and the `/copy` message isn't either.

Two techniques give selection back to the terminal and avoid OSC 52. For a single selection, drag while holding the native-selection key, which is `Fn` in Terminal.app and `Option` in iTerm2, then press the usual copy shortcut such as `Cmd+C`. For a whole session, set `CLAUDE_CODE_DISABLE_MOUSE=1` on the remote machine.